**Q: Could someone post a full user turn for cited RAG with Claude in Go? I keep seeing fragments and can't picture how the retrieved passage and the question fit together.**

They share a single user message. For RAG (retrieval-augmented generation, where Claude answers from text you looked up) in the Anthropic Go SDK, pass `anthropic.NewUserMessage` two blocks: the `search_result` block holding your passage, and a text block holding the question.

```go
msg := anthropic.NewUserMessage(
    anthropic.ContentBlockParamUnion{OfSearchResult: &anthropic.SearchResultBlockParam{
        Source:    "https://docs.example.com/auth",
        Title:     "Authentication",
        Content:   []anthropic.TextBlockParam{{Text: "Send the API key in the Authorization header."}},
        Citations: anthropic.CitationsConfigParam{Enabled: anthropic.Bool(true)},
    }},
    anthropic.NewTextBlock("How do I authenticate?"),
)
```

Put `msg` in the `Messages` slice of `anthropic.MessageNewParams` and call `client.Messages.New` with a model such as `"claude-opus-5-6"`. The Claude API returns the cited text on each `TextBlock`'s `Citations`.